Being able to read content through the Claude Compliance API does not permit removing it. A Compliance Access Key with only `read:compliance_user_data` that sends a `DELETE` for a chat, file, project or code artifact is refused with a 403 `permission_error`. The split stops read-only audit keys from deleting anything. The `Needed:` part of the message names the missing scope, which must be chosen while creating a replacement key: `delete:compliance_user_data`.